**My loop in the TypeScript Agent SDK logs message objects. How do I get only the text Claude wrote?**

Keep the messages whose `type` is `"assistant"`, then pick the text blocks out of their content and join them:

```typescript
import { query } from "@anthropic-ai/claude-agent-sdk";

const q = query({
  prompt: "Hello!",
  options: { model: "claude-opus-4-7" }
});

for await (const msg of q) {
  if (msg.type === "assistant") {
    const text = msg.message.content
      .filter((block) => block.type === "text")
      .map((block) => block.text)
      .join("");
    console.log(text);
  }
}
```

The identical filter works inside a `for await (const msg of session.stream())` loop from the V2 session API. V2 exists only in Agent SDK 0.2.x or earlier and was removed in 0.3.142.